The event types in an Amazon Bedrock `converse_stream` stream include `messageStart`, `contentBlockStart`, `contentBlockDelta`, `contentBlockStop`, `messageStop` and `metadata`. Each one serves a different purpose while Claude's reply is streamed. For example, `contentBlockStart` marks a new content block, and `contentBlockDelta` carries the generated text chunks. Printing the events in Python shows which types a given response produces, with `response` being the value returned by `converse_stream`:

```python
for event in response["stream"]:
    print(event)
```